# Proposal Review: Replacing Another MCP Team's Deployment Setup

This is an illustrative review of a hypothetical proposal, measured against the charter of the Infrastructure Working Group (Infrastructure WG) of the Model Context Protocol (MCP) project.

**The proposal.** A contributor suggests writing a new deployment tool from scratch, moving another team's working website onto it, and configuring it by hand.

**Comment 1: the subject fits.** Hosting and publishing are in scope: websites, documentation hosting, CI/CD, deployment, package publishing access, domains, DNS and certificates. The same holds for supporting resources (compute, storage, credentials, and other infrastructure MCP needs now or adopts later) and for maintenance (monitoring, upgrades, recovery, ownership changes and removal of unused resources).

**Comment 2: the target does not.** The charter says to begin with gaps and repeated manual work and to leave infrastructure that works well in place. Because this site belongs to another team, changing its setup or ownership needs agreement with the responsible owners. Requiring the migration or taking over the service without that agreement is out of scope.

**Comment 3: reuse first.** The group should build on existing repositories and tools, which argues against a from-scratch tool.

**Comment 4: manual configuration leaves no record.** Configuration and changes should be recorded so that they can be reviewed and reproduced, and shared workflows should make resources easy to create, manage and remove.

**Comment 5: who decides.** The Infrastructure WG Leads decide autonomously whether this is a priority, as they do for meeting logistics and scheduling. An in-scope infrastructure or automation design is settled by Infrastructure WG consensus. Infrastructure maintainers handle routine maintenance within agreed policy, an authority that covers infrastructure the Infrastructure WG owns.